**Catching `Anthropic\Core\Exceptions\APIConnectionException`**

`APIConnectionException`, in the namespace `Anthropic\Core\Exceptions`, is thrown by the Claude API PHP SDK once a call has timed out and its retries are used up. A single timed-out attempt is retried first, up to `maxRetries` times (2 by default). The timeout involved is the one set on the HTTP client.

```php
use Anthropic\Core\Exceptions\APIConnectionException;

try {
    $message = $client->messages->create(
        model: 'claude-opus-5-6',
        maxTokens: 1024,
        messages: [['role' => 'user', 'content' => 'Hello']],
    );
} catch (APIConnectionException $e) {
    echo "The request did not complete\n";
}
```